**Elixir LS plugin for Claude Code: it only handles .ex and .exs, not Phoenix templates, right?**

That's mistaken, because Phoenix templates are covered too. The Elixir LS plugin, which connects the ElixirLS language server to Claude Code, supports three file types. Files ending in `.ex` are Elixir source, files ending in `.exs` are Elixir scripts, and files ending in `.heex` are Phoenix HEEx templates. A Phoenix project's HEEx templates therefore fall within the plugin's supported files alongside its ordinary Elixir source and scripts.